**How to pick scopes for a Zoom Events reporting app**

These steps use the granular OAuth scopes reference in the partner-built Zoom plugin for Claude, part of Anthropic's knowledge-work-plugins GitHub repository. A granular scope is an OAuth scope that the reference lists against a particular Zoom API endpoint. Every scope below is a `read` scope, and each is also listed with an `:admin` suffix.

1. Decide whether the app needs lists of people. The Registrants group has two endpoints. Listing registrants uses `zoom_events:read:list_registrants`, and listing session attendees uses `zoom_events:read:list_session_attendees`.

2. Choose the attendance reports. The event attendance (Live or Lobby) report takes `zoom_events:read:event_attendance`, while the session attendance report takes `zoom_events:read:session_attendance`.

3. Choose the registration reports. The event registrations report is under `zoom_events:read:event_registration`, and the VOD (video on-demand) channel registration report is under `zoom_events:read:vod_registrations`.

4. Add any of the remaining reports. The event survey report uses `zoom_events:read:list_session_surveys`, the chat transcripts report uses `zoom_events:read:chat_transcripts`, and the custom report uses `zoom_events:read:custom_report`.

An app that calls all seven report endpoints would draw on these base scopes:

```
zoom_events:read:event_attendance
zoom_events:read:session_attendance
zoom_events:read:event_registration
zoom_events:read:vod_registrations
zoom_events:read:list_session_surveys
zoom_events:read:chat_transcripts
zoom_events:read:custom_report
```

Session attendees and session attendance are easy to confuse. The first is a list in the Registrants group with the resource `list_session_attendees`, and the second is a report in the Reports group with the resource `session_attendance`.